After a month away from a project, a freelance web developer cannot remember which add-ons she put into Claude Code. She wants to see what is there, read about one of them, and add another.

Those add-ons are plugins: installable collections of skills, commands, agents and hooks. The plugins reference of the claude-automation-recommender skill, from the claude-code-setup plugin in anthropics/claude-plugins-official, gives three management commands, one for each of her needs:

```bash
# Install a plugin
/plugin install <plugin-name>

# List installed plugins
/plugin list

# View plugin details
/plugin info <plugin-name>
```

She runs `/plugin list` first, which takes no name and lists what is installed. To read about one entry, such as hookify, she runs `/plugin info hookify`. To add the official UI development plugin, she runs `/plugin install frontend-design`.